One developer on a platform team objects to moving AI work into the company's own data center. He fears the team will be stuck on older models while cloud users move ahead, and that his code will have to target a different interface.

Anthropic addressed both points when it announced Claude via AWS AI Factories. An AI Factory is a dedicated deployment that AWS builds and operates in the customer's data center, with Claude served through Amazon Bedrock inside it. Anthropic said new Claude models will be available in a customer's AI Factory when they launch in AWS Regions. It also said they will come with the same Bedrock capabilities and APIs. One limit applies to the lineup: access to Claude Fable models will vary by geography.